**Letting a gateway authenticate for Claude Code**

When a gateway handles cloud authentication, Claude Code can skip its own, and the variable to use depends on the platform behind the gateway. Amazon Bedrock reached through, for example, an LLM gateway calls for `CLAUDE_CODE_SKIP_BEDROCK_AUTH`. A gateway that signs requests for Claude Platform on AWS calls for `CLAUDE_CODE_SKIP_ANTHROPIC_AWS_AUTH`. One that attaches the credentials for Claude Models on Google Cloud (Anthropic managed) calls for `CLAUDE_CODE_SKIP_ANTHROPIC_GOOGLE_CLOUD_AUTH`.